Leila leads customer support at a software company and runs a monthly report on how her teams use Claude. This time she starts it with three teams selected and the request is refused. Minutes earlier, an administrator had deleted one of those teams' groups.

The deleted group is the cause. Leila is a delegate for smart reports in Claude Enterprise, which means she can report only on the groups, departments, or cost centers assigned to her. When a delegate tries to run a report with a selection that no longer exists, the report is refused and the delegate can pick again.

She clicks "New report" and chooses from the **People in scope** menu, which offers only her assigned values. If she needs a replacement group, she has to ask someone like an Owner to add it to her row, since delegates can't open **Manage access**.